Reported `list_cost` is a rounded view of what a Claude Managed Agents session has consumed at public list rates. It is given to the nearest cent and can be up to half a cent above or below the exact amount, while budget enforcement compares exact amounts. A session whose reported figure equals its cap may not be paused yet. To know that the cap was reached, rely on `stop_reason: budget_reached` or on the 400 returned for a `user.message`.